To control its own streams, a Windows app built on the Zoom Video SDK asks the root object `sdk` (an `IZoomVideoSDK*`) for a helper. Video comes from `sdk->getVideoHelper()`, which returns an `IZoomVideoSDKVideoHelper*`. Audio comes from `sdk->getAudioHelper()` as an `IZoomVideoSDKAudioHelper*`, sharing from `sdk->getShareHelper()` as an `IZoomVideoSDKShareHelper*`, and chat from `sdk->getChatHelper()` as an `IZoomVideoSDKChatHelper*`. In the singleton tree that the Zoom plugin's "SDK Architecture Pattern" guide lays out, these four helpers make up Level 1, directly below the root.